Teams that deploy plain manifests should settle the certificate question first when planning a Claude Enterprise MCP tunnel. Only "Your own server certificate" supports that route; "Setup token" and "Your own CA" don't. Having rendered the chart to `rendered.yaml`, they send it to the cluster through Kustomize or `kubectl apply`, then watch the deployment roll out:

```bash
kubectl apply -f rendered.yaml
kubectl -n mcp-tunnel rollout status deployment/mcp-tunnel
```